Screens, logic and stored data are the parts of an app that Claude designs when a user describes a Progressive Web App (PWA) to be built with one particular marketplace plugin. Turning those designs into device-side code and server-side code is a separate compilation step, handled by the service whose account holds the design. That service is Exotool, and the workflow belongs to the Exotool plugin for Claude.